**Q: People keep mentioning "the Inspector" in MCP threads. What is it, and where does it live?**

The MCP Inspector is a development tool for the Model Context Protocol (MCP), and its repository is github.com/modelcontextprotocol/inspector. It belongs to the group called MCP development tools, which are tools for developing MCP servers (programs that provide context) and MCP clients (components that connect to those servers).

Development tools are one of the four projects that make up MCP. The other three are the MCP Specification, the MCP SDKs for different programming languages, and the MCP Reference Server Implementations. The Inspector has its own repository, separate from the reference servers at github.com/modelcontextprotocol/servers.